**Q: How many beta flags am I juggling to restrict web domains? One for search, one for fetch, one for agents?**

Just one, and only if you use Managed Agents. On Claude Platform, beta headers are how you access experimental features and new model capabilities before they become part of the standard API. For web domain restrictions, the single required header is:

```
managed-agents-2026-04-01
```

It is tied to an API, Managed Agents, and not to an individual tool, so no separate header is listed for `web_search` or for `web_fetch`. Setting `allowed_domains` or `blocked_domains` on those tools in a Messages API request has Available status, with no required beta header listed.